**Passing work between legal agents without direct calls**

Suppose `launch-radar` finds a launch that requires a full review memo from another agent. No direct call is made, since named agents in Anthropic's anthropics/claude-for-legal cookbooks do not call one another. A router delivers the need to the target session as a new steering event, a message that directs its work. That router is either the team's event bus or the reference script `scripts/orchestrate.py`, which validates payloads against a schema and applies a hard allowlist of targets. The item it routes, placed by the first agent in its output, is a `handoff_request`.